A platform engineer at a logistics company keeps her infrastructure in Terraform. She wants that configuration to see which AI agents her organization already has, without copying their IDs in by hand.

The `anthropic_beta_agents` data source does this. It belongs to the Anthropic Terraform provider, which is installed from `anthropics/anthropic` and manages an Anthropic organization and its Claude Managed Agents resources as code. The data source returns agents in a read-only attributes list called `items`. No argument is required, so an empty block is enough:

```hcl
data "anthropic_beta_agents" "all" {}

output "agent_names" {
  value = data.anthropic_beta_agents.all.items[*].name
}
```

Five optional arguments adjust the request: `betas`, `created_at_gte`, `created_at_lte`, `include_archived` and `max_items`. The provider is in public beta, and Anthropic says there may be breaking changes that require updates to her configuration.